**Q: Our config builds MCP server names automatically from host and port, and occasionally the name comes out blank. Will that be trouble on Claude Sonnet 5.6?**

Both cases will be. With the MCP connector, Claude Sonnet 5.6 rejects a server name that is empty, is too long, or contains an unsupported character, and the colon in a name like `localhost:8080` is one such character. The result is a 400 error that gives the limits.

Change the generator to emit short names made of ASCII letters, digits, hyphens and underscores, along the lines of `example-mcp`. Names of that kind need no change. For anything else that you'd like to keep, send Claude Sonnet 5.6 a request that lists those servers and see whether it accepts them.